Daniel pushed a new Claude Code policy to laptops through the company's device management system yesterday, and he has no idea whether it arrived. Trying blocked commands one by one seems like a slow way to find out.

Claude Code can show directly whether managed settings are in play. Managed settings are the organization's policy, and they take precedence over a developer's local configuration. Daniel asks a developer to open Claude Code in a terminal and run:

```
/status
```

On the **Status** tab, the developer finds the list of setting sources and looks for the entry `Enterprise managed settings`. Seeing it there verifies that the managed settings reached that device. This is the check to run after configuring managed settings, whether they come from the Claude admin console, a mobile device management (MDM) system or a file on disk.